A print shop's developer wants a technician to message Claude from a phone and have it operate the office PC. In the admin settings the relevant switch won't turn on. The shop uses Claude Enterprise with its own encryption key.

The switch is Computer access, which lets Claude use a member's computer during cloud runs of scheduled tasks and in chats on the web or in the mobile apps. With a customer-managed encryption key (CMEK), it is off and can't be enabled, so the phone plan won't work.

Chats in Claude Desktop on that same computer aren't governed by this setting. If the work happens in a browser, Claude in Chrome lets Claude use a member's browser and is encrypted with the shop's key. Its setting is reached in claude.ai from the Claude in Chrome item under **Organization settings** (https://claude.ai/admin-settings/browser-extension).